**A middle price point between Haiku and a larger Claude model**

When a Claude Haiku model (for instance `claude-haiku-4-5-20251001`) needs more intelligence, moving the whole workload to a larger model is one option. A cheaper one keeps Haiku as the working model, called the executor, and lets it ask an Opus or Fable model for strategic advice during generation. Spending rises above the Haiku-only level but stays under the cost of upgrading the executor. On the Claude API this setup is the advisor tool, which is in beta.